**The Billing issue card in Claude Desktop**

**Billing issue** is the card that the Claude and Code tabs of Claude Desktop show when an LLM gateway answers with HTTP `402` at a spend limit. The app's own explanation comes first, and the gateway's message sits below it. In the Claude tab, this card needs Claude Desktop 4.4212.0 or later. Versions before that put the gateway's message in a **Something went wrong** card in the Claude tab, with a **Try again** button.